`Anthropic::Errors::Error`, defined in `lib/anthropic/errors.rb`, is the base of everything the Anthropic SDK for Ruby raises on its own behalf, so one clause rescues the whole family:

```ruby
rescue Anthropic::Errors::Error
```

Some failures are deliberately kept outside it. Bad arguments or option combinations at public entry points raise `ArgumentError`, and asking a platform client for a resource it can't offer raises `NotImplementedError`.